To keep experiments apart from production, the developer of a language-school scheduling bot opens a second organization for staging under the company's existing account on Claude Models on Google Cloud (Anthropic managed). Production already has zero data retention (ZDR, meaning Legacy ZDR), the arrangement in which Anthropic does not store prompts or responses at rest after responding, apart from legal or misuse exceptions. He marks staging "identical to prod."

It is not identical yet. ZDR is enabled organization by organization, and sharing an account does not pass it along. This holds on Claude Models on Google Cloud (Anthropic managed), on Claude Platform on AWS and on the Claude API.

To make staging match, he asks the Anthropic account team to enable ZDR for the new organization. Each further organization he creates needs the same step.